A platform engineer at a payments company notices that Robin's Claude Code requests aren't counted toward any team. Robin insists that the team name is in the repository settings.

Robin's `spend.metered` events, the cost records in the Claude apps gateway's audit log, show `billing_group_ignored: true`. That flag means the request named a group that the identity provider (IdP) didn't send. The engineer can see Robin's last-seen IdP groups through the gateway's admin API, filtering by Robin's OIDC `sub`:

```
GET /v1/organizations/spend_limits/effective?user_ids[]=robin-0001
```

Each returned row includes a `groups` array. The engineer compares it with Robin's `attributionProject` setting in Claude Code, which must be spelled as the IdP sends the group, letter case included. The `user_ids[]` filter travels in the query string, so a fronting proxy or load balancer captures it in its access logs.